**Delete Plugin and `manual` marketplaces**

Delete Plugin (`DELETE /v1/organizations/plugins/{plugin_id}`), in the Plugins API for Claude Enterprise organizations, deletes only Plugins that sit in a `manual` marketplace. It does not delete a Plugin that is synchronized from a repository, and a request aimed at one returns HTTP 400. The way to remove a synchronized Plugin is to remove it from the repository that it comes from.